You have defined an agent in Terraform and now want it running. The route depends on timing. For runs that should begin on a schedule, use a scheduled deployment. To start one yourself, read the Terraform outputs and create the session through the SDK. There's no option of declaring the run in the configuration, because Managed Agents sessions aren't resources in Anthropic's Terraform provider.